"Which machine actually executes these commands?" asks a new hire at a pottery-studio booking app. He has been reading the code of an assistant that tidies image folders, and he assumed that Anthropic's servers log in and run each command remotely.

The assistant uses the Claude bash tool on the Messages API (`/v1/messages`), and that tool is client-side: it runs in the developer's own environment. Claude sends a `tool_use` block naming a command, the booking app executes it in a bash session that it owns, and the output travels back to Claude in a `tool_result` block.

For data handling, the bash tool is HIPAA eligible. It is also eligible for zero data retention, with the exception that restrictions apply to Covered Models. Because the output is returned to Claude, the app should redact credentials and other secrets from it first.